Beatriz administers a Linux server with little memory to spare. Claude Code processes left by colleagues who closed Claude Desktop days ago pile up, so she has been hunting them down by hand each Friday.

After a Claude Desktop SSH session disconnects, Claude Code and Desktop's helper process can keep running on the remote machine. The helper stops and ends them if Desktop doesn't connect for 30 days. On a Linux remote machine, an administrator can end them sooner by setting a limit on how long the processes run with no connection.

Beatriz nearly skipped this option, because the guide that explains the limit is written for organizations using a third-party provider. Her team signs in to Desktop with Claude accounts, and the limit applies to them too.